**Q: I finished Introduction to Model Context Protocol on Claude Academy. I figured that was the only MCP course they had. Is there anywhere to go next?**

The introductory course isn't the only one. Claude Academy also offers "Model Context Protocol: Advanced topics", a separate course with 11 lessons and 1 quiz. It appears in the "Learn more" list on the Claude Platform page, while the introductory course, which has 10 lessons and 1 quiz and teaches building Model Context Protocol (MCP) servers and clients with the Python SDK, sits under "Start here".